**How to connect Jira to the product-legal plugin and confirm it**

The product-legal plugin from Anthropic's claude-for-legal repository can use a launch tracker (Jira, Linear or Asana), document storage (Google Drive or SharePoint) and Slack. None of them is mandatory. Core features run with file access alone, and a feature whose connector is missing falls back to a manual alternative instead of failing silently. Without Jira, you paste PRDs (product requirements documents) and review docs directly; with it, the launch-watcher agent can pull tickets automatically.

**Step 1. Add the connector.** The plugin's cold-start-interview skill gives these routes as its example:

- In Claude Cowork: Settings → Connectors → Add → Jira → sign in.
- In Claude Code: add the Jira MCP to your config, or use `/mcp`.

**Step 2. Re-run the integration check.** If you connected Jira after setup, run:

```
/product-legal:cold-start-interview --check-integrations
```

**Step 3. Read the status mark.** The skill treats a connector listed in `.mcp.json` as *available* and one that actually responds as *connected*. Claude is instructed to report:

- ✓ only when a test call, such as a simple MCP list or search, succeeds;
- ⚪ "configured but not verified," with a one-line how-to, when it cannot test;
- ✗ when the connector is not found, together with the manual fallback and how to connect.

Configuration alone never earns a ✓.

**Step 4. Find the result in the config.** The plugin config holds an `## Available integrations` section. The interview writes it, along with `## Who's using this`, immediately after `## Who we are`, and it updates `## Outputs` so that the work-product header depends on your role.